Risk detection is a feature of self-hosted Claude Managed Agents that reviews the recent sessions of your agents. You turn it on in the console on your own server and choose which agents it covers. The feature works by running checks, and it reports the results on the **Risk detection** page, organized by risk and by agent.